Say a search tool needs a revised schema in the middle of a Claude API conversation. Rewriting its entry in place would fail the preserved-thinking prefix check, which expects the context before replayed `thinking` blocks to be unchanged. By default one safe route exists: offer the revised text as a tool with a different name. Keeping the original name requires appending a `tool_addition` that holds the new definition, and that option is available only under the `inline-tools-2026-09-15` beta.